`timezone` in the `schedule` of a Claude Managed Agents (beta) scheduled deployment takes an IANA identifier, for example `"America/Los_Angeles"`. The cron expression is matched against literal wall-clock time in that zone. With `America/New_York`, `"0 20 * * *"` fires at 8:00 PM local whether EST or EDT applies. Clock changes bring two exceptions: a time missing from a spring-forward day, such as 2 AM, is not triggered, and a time repeated on a fall-back day fires twice.